**I'm new to this and a bit puzzled. If people go to the trouble of uploading something to Scribd, why would so many of them leave the description blank or thin?**

Steve Neola, Senior Director of Product at Scribd, put it down to effort. In Anthropic's case study on Scribd, Inc., he said: "When a creator uploads a document to Scribd or a deck to SlideShare, they've already done the work of creating the content." He continued: "Attaching metadata like titles, descriptions, or categories is extra work for them." In his account, the creator's main job is finished once the document or deck exists, and labelling it is an additional step. Scribd, Inc. turned to Claude to generate that metadata automatically.